**Adjusting a weekly plan document in Claude**

Claude can restructure a weekly plan document that it has created when the user asks in a follow-up prompt. It can make the document more compact or more detailed, change its styling, or add information. A single request can combine several changes, for example tighter spacing so that more content fits on one page, Arial instead of Times New Roman, and a list of attendees with their email addresses for each meeting.